**Q: Hi! A small agency wants to use our promptable Claude tool, but it didn't come out as eligible for Enterprise Frontier Safeguards. Do I have to tell them no?**

You can take them on. On a promptable offering, Enterprise Frontier Safeguards (EFS) is limited to eligible end customers, and they need to be eligible when you first serve them. That limit governs who receives EFS. It doesn't close the offering to everyone else.

The agency can be served with standard data retention and human review instead of EFS. Make sure your team describes it that way to them, since EFS won't apply to their account. The standard terms are described at https://support.claude.com/en/articles/15425695-covered-models.